Finding which Workspaces have a particular user profile attached is possible with the List Workspaces call of the Claude API, `GET /v1/organizations/workspaces`. Up to 10 profile IDs (`uprof_...`) fit in one request, and a Workspace matches when one of them is attached to it. The query parameter for this is `user_profile_ids[]`. Paging under it runs forward only: use the `after_id` cursor, since `before_id` is not accepted in combination with it.